**Does Claude's sandbox keep its state between my API requests when it's calling tools from code, or do I start fresh every time?**

You start fresh unless you reuse the container. Programmatic tool calling on the Claude API, where Claude writes code that calls your tools, runs in the same containers as the code execution tool. Each request creates a new container unless you point it at an existing one.

Responses return the ID in the `container` field, together with an `expires_at` timestamp:

```json
"container": {
  "id": "container_xyz789",
  "expires_at": "2026-01-20T14:30:00Z"
}
```

To keep state, pass that ID back on the next request. In the Python SDK, that means adding `container="container_xyz789"` to `client.messages.create(...)`.